Outcomes in Claude Managed Agents, which give a session a target and a rubric (a markdown list of gradeable criteria) to iterate against, can be used on three platforms:

- Claude API
- Claude Platform on AWS
- Claude Models on Google Cloud (Anthropic managed)

The status is beta on each of the three. The Google Cloud entry refers specifically to the Anthropic managed offering. On all of them, outcomes are reached through the Managed Agents API.